An operations engineer, Dele, has Claude adjust configuration files. When an edit fails, his alert sometimes reads "Edit failed: None," which helps nobody on call.

He is printing a field that is allowed to be empty. In a Claude Messages API response, a failure of the `text_editor_code_execution` tool appears as a `text_editor_code_execution_tool_result_error` inside the `text_editor_code_execution_tool_result` block. It has an `error_message`, which is a string or null, and an `error_code` with one of five values: `invalid_tool_input`, `unavailable`, `too_many_requests`, `execution_time_exceeded`, or `file_not_found`. Dele should lead the alert with the code and append the message only when there is one.

His Python alert builder, given the parsed block:

```python
err = block["content"]
if err["type"] == "text_editor_code_execution_tool_result_error":
    text = f"Edit failed: {err['error_code']}"
    if err["error_message"] is not None:
        text += f" ({err['error_message']})"
```